The **Set by admin** badge appears on **Content capture**, the checkboxes that choose which content Cowork's OpenTelemetry events carry, once the organization has a saved selection. While nothing is saved, the `otlpContentCapture` key, a managed configuration key deployed to each user's device, decides alone what content is carried by the Cowork sessions that follow the key. Monitoring is available on Team and Enterprise plans.